**Code review flagged `os.path.join(out_dir, f.filename)` in my Claude Managed Agents download loop. Keeping the original name seems friendlier, so what's wrong with it?**

The reviewer is right. The `filename` on a Managed Agents session file is untrusted, so it should not become a local path. Build the path from the file's ID, inside a directory named for the session. With the Python SDK's beta files API, where `f` is an entry from `client.beta.files.list`:

```python
import os

out_dir = os.path.join("session_files", session.id)
os.makedirs(out_dir, exist_ok=True)

file_content = client.beta.files.download(f.id)
out_path = os.path.join(out_dir, f.id)
file_content.write_to_file(out_path)
print(f"Saved {f.filename} to {out_path}")
```

The last line keeps the friendly part: it prints the original name beside the saved location, while the path itself depends only on `session.id` and `f.id`.